**Q: What's in `ccd-session-secrets`, and when does it get emptied?**

In Claude Desktop on third-party (3P), `ccd-session-secrets/<session-id>/` sits in the application-data directory and holds the short-lived AWS credentials files of one session on Amazon Bedrock or Claude Platform on AWS with in-app AWS sign-in. A session on Google Cloud's Agent Platform writes no file there. The directory is created with owner-only permissions: mode `0700` on macOS and per-user ACLs on Windows.

A session's folder is created when the session starts and removed when the session ends. On top of that, the app sweeps the whole `ccd-session-secrets` directory at each launch, at each quit, and when the user signs out of the inference provider.